Pause memory is one of two options offered when a user disables Claude's memory with the Generate memory from chats toggle in Settings. Claude keeps its existing memory, including sensitive topics if that is turned on, but doesn't use it or make new memories. Conversations held while memory is paused aren't added later when it is turned back on. Unpausing turns on both memory and sensitive topics memory.